Kwame maintains a Claude Code plugin whose hooks module is written in TypeScript. A type mistake once reached his users, and he now wants his build pipeline to stop when another one appears.

`claude plugin validate` covers this. Claude Code 2.1.323 (November 12, 2026) added type checking of a plugin's TypeScript hooks module to that command. Each finding is reported as a warning, so a plain run shows the problem without failing on it. The `--strict` flag makes validation fail on such a finding.

```bash
claude plugin validate --strict
```

Kwame runs the command without the flag while he is editing, reads the warnings and fixes them. The pipeline uses `--strict` with Claude Code 2.1.323 or later, so a type finding blocks the release.